After an afternoon of failed fixes, the developer of a parking-permit chatbot drafts a ticket that says only, "Claude rejects my conversation history, something about reasoning blocks." Her logger kept the first few words of the error and discarded the response headers.

A request for help with a Claude API thinking error should include two things: the `request-id` header of the response and the whole error message. A paraphrase loses detail, because several different thinking errors are all 400 `invalid_request_error` responses. For example, `messages.{i}.content.{j}.thinking.signature: Field required` is about a missing signature, while another message covers a signature that was cut short, changed, or sent empty.

She changes the logger to save the `request-id` header and the untrimmed message, reproduces the failure, and sends support both.